**`stop_reason` and `caller` as pause signals**

`stop_reason` reports why a Claude API response ended, and `caller` on a `tool_use` block reports how the tool was called. In programmatic tool calling (tools called from code via `code_execution_20260120` or later), checking both reveals whether code is paused for your client. A paused response has `stop_reason: "tool_use"` and a `tool_use` block whose `caller` names a code execution version, as in this excerpt:

```json
{
  "content": [
    {
      "type": "tool_use",
      "id": "toolu_def456",
      "name": "query_database",
      "input": { "sql": "<sql>" },
      "caller": { "type": "code_execution_20260120", "tool_id": "srvtoolu_abc123" }
    }
  ],
  "stop_reason": "tool_use"
}
```